**Our security team wants the shortest possible allowlist for Claude Code, and they've asked whether `code.claude.com` is where the coding requests go. I assumed so from the name. Will blocking it break everything?**

It won't. Claude API requests go to `api.anthropic.com`, while `code.claude.com` serves Claude Code documentation lookups. Two things use it: the built-in claude-code-guide agent, which looks up Claude Code documentation, and pre-approved requests from the WebFetch tool.

Blocking `code.claude.com` affects those documentation lookups and nothing else. Your team can decide on that basis: keep the host on the allowlist if developers should be able to have Claude Code look up its own documentation, or drop it and accept losing those lookups.